**The PHI checkbox when turning on EFS**

A required checkbox about protected health information (PHI) appears in the Claude Console for some organizations that already have access to Enterprise Frontier Safeguards (EFS), a Claude Platform beta. It applies when the organization has both a Legacy Zero Data Retention (ZDR) arrangement and a Business Associate Agreement (BAA) with Anthropic. The checkbox is not a one-time step: it shows each time EFS is turned on for a workspace.